Where do grading updates show up? A developer at a bike-share operator asked this while wiring up an agent that writes monthly fleet-maintenance reports, and nearly built a second listener just for review progress.

One listener is enough. In Claude Managed Agents (beta), an outcome is a task plus a rubric, sent as `user.define_outcome` and scored by a separate grader. Its three events appear on the standard event stream (`sessions.events.stream` or `sessions.events.list`), alongside the usual `agent.*` and `session.*` events:

- `span.outcome_evaluation_start`: the grader began scoring an iteration.
- `span.outcome_evaluation_ongoing`: a heartbeat while the grader runs.
- `span.outcome_evaluation_end`: the grader finished one iteration.

The existing handler only needs another branch. This Python function takes an event's JSON as a dictionary:

```python
def is_grading_event(event):
    return event["type"].startswith("span.outcome_evaluation_")
```

The SDK sets the `managed-agents-2026-04-01` beta header automatically on `client.beta.sessions.*` calls, and outcomes need no additional header.